`CLAUDE_CODE_DISABLE_NONESSENTIAL_TRAFFIC` disables Claude Code's nonessential network traffic when it holds any non-empty value, such as `1`. That covers auto-updates, telemetry, error reporting, the `/feedback` command, Claude-drafted feedback, release notes, the PR and MR status badge checks, and availability checks such as the fast mode check.

```bash
export CLAUDE_CODE_DISABLE_NONESSENTIAL_TRAFFIC=1
claude
```

The variable also disables feature-flag fetching. As a result, Remote Control and the other features that need feature-flag fetching become unavailable.